A technology lead at a regional bank has watched her team run several small AI trials, and management now wants something that works at full scale. Her question is where to read about getting from trial to real deployment while satisfying the bank's standards for compliance, security and performance.

"The Financial Services Guide to Building Autonomous AI Agents," published on claude.com, is addressed to readers in her position. It speaks to financial institutions that are ready to move beyond AI experiments to production-scale deployments meeting the compliance, security and performance standards they require. The guide says it will demonstrate how to build secure, scalable AI agents from two parts: Claude, which it describes as Anthropic's family of foundational models designed for safety and reliability, and Amazon Bedrock's fully managed generative AI infrastructure, through which Claude is deployed. Its listed reading time is 33 minutes.